For development workflows on a Supabase backend, database branching is available from within Claude Code, with the caveat that the capability is marked experimental. That description comes from the Claude plugin marketplace listing, which refers to "experimental database branching for development workflows". The product offering it is the official Supabase plugin for Claude Code.